**The `--side purchasing` option**

`--side purchasing` is an option of the cold-start interview in the Commercial Counsel plugin from Anthropic's claude-for-legal repository. When a user picks both playbook sides, sales (vendor) and purchasing (customer), setup builds the sales-side playbook first. The user then runs this afterward to build the other:

```
/commercial-legal:cold-start-interview --side purchasing
```

The configuration holds both playbooks in parallel, and review skills check which side applies before reading the playbook.